When setting up Anthropic's financial services plugins in Claude, order matters: one plugin supplies the shared tools and data connectors that all the others use, and it should go in first. That same plugin handles core modeling tasks, including comps (comparable company analyses), DCF valuations, LBO models, and 3-statement financials, and it holds every shared MCP connector to financial data providers. It is named financial analysis and is labeled the core plugin.